An IT administrator at an architecture firm, Leila, is asked to supply credentials for a dashboard that tracks how many artifacts employees make with Claude each day. The dashboard developer's question is simple: which key, and where does it go in the request?

The dashboard calls Get Artifact Activity in the Claude API, `GET /v1/organizations/analytics/artifacts`, which returns one day of artifact-creation activity for the organization. This endpoint requires an API key with the `read:analytics` scope, so that is the key Leila provides. The request carries it as a bearer token in the `Authorization` header:

```bash
curl -G https://api.anthropic.com/v1/organizations/analytics/artifacts \
    -H 'anthropic-version: 2026-10-21' \
    -H "Authorization: Bearer $ANTHROPIC_API_KEY" \
    -d 'date=2026-09-01'
```

Here `$ANTHROPIC_API_KEY` is an environment variable holding the key, and the word `Bearer` comes before it in the header value.